`/comps`, the comparable company analysis command in Anthropic's anthropics/financial-services repository, calls for a peer group of 4-6 companies. A peer group is the set of businesses that the subject company is measured against. The command names four criteria for choosing them: a similar business model, a similar scale or market cap range, the same industry or sector, and geographic comparability. Its pre-delivery quality checklist repeats the requirement with the item "4-6 truly comparable companies".